`acknowledge` and `resolve` events sent to the PagerDuty Events API v2 endpoint `POST /v2/enqueue` require only three fields: `routing_key` (the 32-hex-character integration key), `event_action` and `dedup_key` (the key unique to the incident). The `pagerduty-api` skill in Anthropic's claude-tag-plugins repository states this rule for those two actions. A minimal resolve event looks like this:

```json
{
  "routing_key": "<32-hex-char integration key>",
  "event_action": "resolve",
  "dedup_key": "..."
}
```